Starting a conversation beside a web page in Chrome and continuing it later on Claude Mobile, in Claude Desktop, or on the web works because the session belongs to the Claude account, not to the starting computer. Each such conversation also shows up in history with other Claude Cowork sessions. This is how the Claude in Chrome side panel behaves when it runs as a Cowork session: on Team, Max, and Ultra, on Pro once the rollout arrives, and on Enterprise after an admin enables it.